**Q: How many tools in the Readwise plugin for Claude? Any naming pattern?**

A: There are 22, and they split into two groups by prefix. Six tool names begin with `readwise_`; these cover Readwise highlights and the daily review, with `readwise_search_highlights` and `readwise_get_daily_review` as examples. The other sixteen begin with `reader_` and cover Reader documents, tags, highlights and exports, such as `reader_list_documents`, `reader_list_tags`, `reader_create_highlight` and `reader_export_documents`. Highlights appear under both prefixes, so `readwise_create_highlights` and `reader_create_highlight` are two separate tools in the plugin's list. Note that the first name is plural and the second is singular.